# Support reply: "My preview request fails before any event arrives"

Thanks for sending the commands you ran against Claude Managed Agents. Event deltas, the live previews of an agent's output, are in beta with the `managed-agents-2026-04-01` header on the Claude API, Amazon Bedrock, Claude Platform on AWS and Claude Models on Google Cloud (Anthropic managed). Three things need changing.

**The shell is interpreting your brackets.** The parameter is named `event_deltas[]`, and `[]` is a glob pattern. Put the URL in quotes, or percent-encode the brackets as `%5B%5D`.

**The 400 comes from a value that isn't accepted.** You passed `session.status_running`. The parameter takes `agent.message` and `agent.thinking` and nothing else; any other value produces a 400 error, and so does sending more than 100 values. To preview both types, give the parameter twice:

```text
GET /v1/sessions/{session_id}/events/stream?event_deltas%5B%5D=agent.message&event_deltas%5B%5D=agent.thinking
```

The setting belongs to that one connection, so each stream you open needs the parameter again.

**Your subagent's previews are on a different stream.** The request above reads the session-level stream. A subagent's previews show up on that subagent's own thread stream, which accepts the same parameter:

```text
GET /v1/sessions/{session_id}/threads/{thread_id}/stream?event_deltas%5B%5D=agent.message
```

You also asked what is retained. The feature is not eligible for ZDR, with the exception of self-hosted Managed Agents under Legacy ZDR. Sessions are stateful resources, and a transcript stays until you delete it.